**`error_type` and `error` on Claude Code tool result events**

`error_type` appears on Claude Code's OpenTelemetry event `claude_code.tool_result` when the tool failed. It holds an error category string, for example `"Error:ENOENT"` or `"ShellError"`. A second attribute, `error`, holds the full error message, but Claude Code emits it only when the environment variable `OTEL_LOG_TOOL_DETAILS` is set to `1`:

```bash
export CLAUDE_CODE_ENABLE_TELEMETRY=1
export OTEL_LOG_TOOL_DETAILS=1
```

Without that variable, a failed tool call is reported with its category and without the message text.